`type` is the discriminator of the union that Anthropic's typed SDKs use for `configs` entries, the per-tool overrides in the Claude Managed Agents agent toolset. The union has eight members, one per built-in tool, such as `BetaManagedAgentsWebFetchToolConfigParams`. In Go, Java, C# and PHP, every entry is built from its per-tool type, so code written when all tools shared one config type must be updated. Python, TypeScript and Ruby dicts and hashes containing just `name`, `enabled` and `permission_policy` are unchanged. A C# entry:

```csharp
new BetaManagedAgentsWebFetchToolConfigParams { Enabled = false }
```